**Why the Anthropic TypeScript SDK relies on the caller's schema library**

Schemas handed to the helpers in `@anthropic-ai/sdk`, the official TypeScript SDK for the Claude API, are built by the calling application. The SDK must therefore work with the copy of the schema library that the caller has. That requirement decides how the dependency is declared in anthropics/anthropic-sdk-typescript: the library, `zod`, is a peer dependency, and an optional one.